**Q: I'm new to building agents. My coding agent on Claude Fable 5.1 asks for one file, waits, then asks for another, and it feels slow. Is there wording that gets it to ask for them together?**

There is, and a single sentence covers it:

```text
First privately list what you need next; then request every item that doesn't depend on another's result in this one response.
```

It belongs at the end of the current request. The sentence asks Claude Fable 5.1 to batch independent tool calls, meaning calls that don't need each other's output, into one response. The model usually does this already when a request names the items to fetch. The nudge is for coding and computer-use loops, where the next calls are only implied by the task and might otherwise come one per turn.